Leaving out the `thinking` field (`Thinking` in the C# and Go SDKs) does not produce a request without thinking on Claude Opus 5.6. The model applies adaptive thinking whether the field is absent or has the type `"adaptive"`, and there is no setting that switches it off. Messages API applications arriving from Claude Sonnet 5, Claude Opus 5, or Claude Opus 4.1, 4.5, 4.6, 4.7 or 4.8 should reduce the effort level when they want the model to think less.